An engineer building autocomplete for her company's internal tools notices that colleagues dismiss most of what it proposes. She wants to know what actually makes programmers keep an assistant's suggestions.

Windsurf, the AI coding platform that uses Claude, reported a measurable gain from one area of work. Jeff Wang of Windsurf said in Anthropic's case study: "Understanding the codebase and improving that technology over time led to a 38% improvement in how often developers accept our AI suggestions." The figure measures acceptance, meaning how often developers take what the AI offers. Wang credited the improvement to understanding the codebase, the full body of a project's source code, and to refining that technology over time. Windsurf had built its systems for parsing complex codebases through extensive work with large enterprises. The 38% is Wang's claim about Windsurf's own suggestions.